Three mistakes around Claude API on-demand compaction (beta `compact-2026-09-04`) become detectable once the compaction request is captured with the rest of the traffic. The summary may have been requested under a `system` or `tools` that differs from the conversation's. The first request sending the `compaction` block may have changed those fields relative to the compaction request. Or the messages removed from the front of the history may not match the ones submitted for summarizing. The `prefix_diff.py` script tests for all three when that request is in the capture.